`BetaContextManagementConfig` is an example of the context-editing and compaction config types in the Anthropic C# SDK for the Claude API. These configs are beta-endpoint types, defined in `Anthropic.Models.Beta.Messages` and used with `client.Beta.Messages.*`. The fragment below sets context editing on a beta request. `Trigger`, `Keep` and `ClearAtLeast` are optional. The beta value is `context-management-2025-06-27`, not `compact-2026-01-12`, which is for `BetaCompact20260112Edit`.

```csharp
ContextManagement = new BetaContextManagementConfig
{
    Edits = [new BetaClearToolUses20250919Edit
    {
        Trigger = new BetaInputTokensTrigger(30000),
        Keep = new BetaToolUsesKeep(3),
        ClearAtLeast = new BetaInputTokensClearAtLeast(5000)
    }]
},
Betas = ["context-management-2025-06-27"]
```